A developer who wants hypotheses and investigation paths for a bug can paste a stack trace and a description into a free web interface, from any browser, desktop or mobile. That interface is Claude.ai. A developer who wants a command line tool for agentic coding has a second option, Claude Code. Anthropic offers these two routes for debugging with Claude in "Fix software bugs faster with Claude," an article dated October 28, 2025.